Ben's pull request threads have grown long with status notes from `claude[bot]`, and reviewers scroll past them to find the real discussion. He has thought about stopping the bot, but he relies on its fixes.

Those notes come from PR Steward, the Claude Code agent that works on GitHub pull requests, and muting is the feature that fits. A muted PR Steward keeps working while it posts less. It skips most comments that only report progress, such as its first comment and its comment after the pull request merges.

Muting doesn't make it silent. PR Steward still replies in review threads, answers questions, and comments when something needs Ben's attention.

Ben can mute one pull request with the comment `@claude steward mute`, or all of his own with a switch in his claude.ai settings. To find a fix while muted, he checks the pull request's commit list.